An application that already sends `code_execution_20250825` or `code_execution_20260120` is one string away from the latest code execution tool on the Claude API. The documented response blocks are common to all three current versions, so the update concerns the `type` in the request. The value to put there is `code_execution_20260521`, shown here in the Python SDK. On Claude Haiku 4.5 this version acts like `code_execution_20250825`.

```python
tools=[{"type": "code_execution_20260521", "name": "code_execution"}]
```